**`PrivateKeyJwtProvider` (MCP TypeScript SDK)**

`PrivateKeyJwtProvider` from `@modelcontextprotocol/client` authenticates a Model Context Protocol (MCP) client with a JWT private key under the OAuth client credentials flow. The example passes `clientId`, a `privateKey` read from the environment variable `CLIENT_PRIVATE_KEY_PEM`, the `algorithm` `"RS256"`, and `expectedIssuer`, which pins the authorization server that provisioned the credentials.

```typescript
import { PrivateKeyJwtProvider } from "@modelcontextprotocol/client";

const provider = new PrivateKeyJwtProvider({
  clientId: "my-service",
  privateKey: process.env.CLIENT_PRIVATE_KEY_PEM,
  algorithm: "RS256",
  expectedIssuer: "https://auth.example.com",
});
```